**Decision guide: choosing video settings for Zoom RTMS**

Four questions determine a Zoom RTMS video configuration. The answers come from the RTMS media-types reference in the partner-built Zoom plugin for Claude, where most options are numeric codes.

**What frame rate is needed?** RTMS video runs at 1-30 fps, and 25 is typical. This choice settles the codec.
- At 5 fps or lower, use JPG (5) or PNG (6).
- Above 5 fps, use H.264 (7).

**Which resolution?** Choose among SD (1), HD 720p (2), FHD 1080p (3) and QHD 2K (4).

**Which view?** The `data_opt` field selects single active (3), speaker view (4), gallery view (5) or single individual stream. To follow the active speaker, the plugin's example uses H.264 at 720p:

```javascript
const videoParams = {
  codec: 7,         // H.264
  resolution: 2,    // HD 720p
  fps: 25,
  data_opt: 3       // Single active speaker
};
```

**Must the stream stay on one chosen person?** If so, use the single individual participant pattern, added in March 2026, which selects one participant's camera stream at a time. It fits per-user vision processing, a camera feed picked by a moderator, or deterministic focus on one participant in place of active speaker switching. Setting it up involves three actions: set `data_opt` to `VIDEO_SINGLE_INDIVIDUAL_STREAM`, subscribe to `PARTICIPANT_VIDEO_ON` / `PARTICIPANT_VIDEO_OFF`, and send `VIDEO_SUBSCRIPTION_REQ` with that person's `user_id`.

Do not choose this pattern to collect several individual cameras at once. It is not a multi-participant subscription feature, RTMS currently supports only one individual participant video stream at a time, and a new subscription overrides the previous one.